An architecture studio shares floor-plan artifacts in Claude with outside contractors, and its systems manager keeps a hand-made spreadsheet of which contractor account actually got in and what each may do. The Compliance API can replace the spreadsheet. Its feed at `GET /v1/compliance/activities` records a `claude_artifact_invite_accepted` activity when someone outside the organization signs in with a verified account and accepts an invitation; the activity is stored in the artifact owner's organization.

Two fields cover his columns. `invitee_user_id` is the tagged user ID of the outside account that accepted, so it names the account itself. `role` is the access level that the invitation grants, for instance `reader`. He retrieves these rows with:

```
GET /v1/compliance/activities?activity_types[]=claude_artifact_invite_accepted
```